**I thought a federation rule in the Claude API had just one `workspace_id`. Is that the only workspace field my code should read?**

There are three. The example response for List Federation Rules (`GET /v1/organizations/federation_rules`, beta organization API) shows a rule with `applies_to_all_workspaces`, a boolean; `workspace_id`, a string; and `workspace_ids`, an array of strings. Here they are with the example's placeholder values:

```json
{
  "applies_to_all_workspaces": true,
  "workspace_id": "workspace_id",
  "workspace_ids": [
    "string"
  ]
}
```

The singular and plural names are easy to confuse, so check that your parser treats `workspace_id` as one string and `workspace_ids` as an array.